Extended thinking has two remaining uses in the Claude Messages API. The first is getting thinking from a model that rejects adaptive thinking. The second is keeping existing code that sets `budget_tokens`, the fixed thinking budget, running until it can be migrated. Every other case calls for adaptive thinking, even on a model that would accept either mode. On those models, the effort setting is the control for depth and cost. Extended thinking itself is deprecated, and Claude 4.7 and later models refuse it.